Unified Claude, which combines chat and Claude Cowork in Claude Desktop, was announced in Anthropic's Claude changelog as generally available and on by default. The announcement applies to current versions of Claude Desktop and to organizations that use one of three third-party clouds: Amazon Bedrock, Google Cloud, or Microsoft Foundry. The entry is titled "Unified Claude on by default on third-party clouds."